The Claude API's data-retention-required error takes two forms, depending on the model called. Normally it is a 400 `invalid_request_error` with this message:

```text
In order to access this model, your organization or workspace must have data retention enabled.
```

Claude Mythos models return a 404 `not_found_error` in its place. That 404 is ambiguous, because lacking access to the model can produce it as well. Have the account team confirm access before turning on retention.